**Limiting where a workload can act**

Until its spending cap is reached, an agent in Claude Managed Agents (beta) is not restricted in its actions by its budget. Reach depends on access, and a workload that can enter several workspaces is able to act in every one. The preferred credential is therefore a Workload Identity Federation rule enabled in a single workspace, with an API key scoped to that workspace as the fallback. Workloads that are trusted to different degrees each belong in their own separate workspace.